**How the Managed Agents agent toolset is configured**

In Claude Managed Agents, an agent receives Anthropic's eight built-in tools (`bash`, `read`, `write`, `edit`, `glob`, `grep`, `web_fetch` and `web_search`) through an `agent_toolset_20260401` entry in its `tools` array. The entry has three fields. Only `type` is required, and its value is `"agent_toolset_20260401"`. The optional `default_config` applies to all of the tools and has the shape `{ "enabled": bool, "permission_policy": {...} }`. The optional `configs` array holds exceptions for individual tools.

An item in `configs` overrides the defaults for a single tool. It is shaped `{ "name": "...", "type": "...", "enabled": bool, "permission_policy": {...} }`, and `name` says which tool it concerns, for example `bash` or `web_fetch`. Items for `web_search` and `web_fetch` additionally accept web settings.

The `type` inside a `configs` item repeats the value of `name`. A request may leave it out, since the server infers it, but every response includes it.

The two layers combine in this configuration, which turns on everything except the web tools and selects `auto`, the permission policy under which the server evaluates each call:

```json
{
  "tools": [
    {
      "type": "agent_toolset_20260401",
      "default_config": { "enabled": true, "permission_policy": { "type": "auto" } },
      "configs": [
        { "name": "web_fetch", "enabled": false },
        { "name": "web_search", "enabled": false }
      ]
    }
  ]
}
```

Here `default_config` sets the baseline, and the two overrides switch off `web_fetch` and `web_search`. The remaining six tools stay enabled under `auto`.